The project retention period in Claude Enterprise custom data retention controls takes priority over the chat retention period. An organization can have custom periods for projects and for chats, and the one set for projects supersedes the one set for any chats. A project's period runs from the time the project was last updated, whereas a chat's period runs from its last message.